**Design note: what an activity poll of remote sessions can't see**

A Claude Enterprise integration that mirrors remote sessions from the Compliance API polls `GET /v1/compliance/apps/sessions/remote` with `order_by=updated_at`. On that endpoint `updated_at` tracks transcript activity, so the mirror needs two more inputs.

**Input 1: a periodic full listing.** Status changes and deletions leave `updated_at` where it was, so the poll never reports them. Rarely, a session's activity time is also recorded late or never, and the poll passes over that activity without an error. Listing all sessions in the default order from time to time addresses these gaps. Transcript retrieval is independent of the activity time, so a transcript can be fetched even when the poll missed the session. The same full listing serves as the recovery path after a long pause: the first page of a poll needs `updated_at.gte` or `updated_at.gt` within the last 30 days, and a longer break calls for one default-order listing before polling resumes.

**Input 2: the Activity Feed, for tags.** In eligible Claude Enterprise organizations, users can put tags such as a cost code on sessions they own outside projects. The list endpoint and the `{session_id}/messages` endpoint both return them as `tags`, formatted like a chat's `tags` object. An `updated_at` poll can miss an edit to them, so the mirror watches `ccr_session_tags_updated`. Three limits shape the handler:

* The activity holds IDs of changed tag keys only, with no key text and no values, so the handler treats it as a signal to reread the tags.
* Moving a session into or out of a project records no such activity.
* When a chat continues in a session, tag edits on that session are recorded as `claude_chat_tags_updated`, so the handler watches that name too.